As an application grows from first experiments to production traffic, the Claude API has a usage tier for each stage, and rate limits vary with it. Entry-level limits belong to Start. Increased limits for a growing application belong to Build. Production workloads get the highest standard limits in Scale. An application that needs more than Scale allows has no higher standard tier, and its owner must contact Anthropic's sales team.